**Do the pages in our connector's Claude sign-up flow need a responsive layout, or can I count on a full-size window?**

You can't count on one. When someone signs up with Claude while adding your connector, your pages might open in a small browser window or in a phone's browser. Check that they work at that size.

The check covers the pages that your authorization server shows along the way: the login page with its Claude button, any sign-up steps for new accounts, and the permission screen where the person allows Claude to access their account. Signing in with Claude is a Beta Service, so the flow's behavior can change.